Carlos, an admin at a food distributor, notices that his rollout meetings jump between options without anyone asking what reversing a choice would cost. The Claude Academy course "Deploying Claude Enterprise with Confidence" gives him a fixed frame. Every lesson that sets a Claude Enterprise configuration decision (Lessons 4 to 11) uses three headings in this order:

1. **Your decision**: what is being decided, in a sentence or two.
2. **The choices you can make**: the options, and what points toward one over another.
3. **If you change this later**: what to consider before reversing, for the admin and for members.

The third step appears for every decision, and where a change is cheap it says so in a sentence. Carlos can run each discussion through the same three steps.